# How to route a non-ledger TRES Finance report to the right GraphQL query

In the TRES Finance plugin for Claude Code, the tres-report-create skill triggers an export by calling the GraphQL query that matches the report's `entitiesType`, its category in the catalog, and passing the report's `exportFormat` code. LEDGER reports use `transaction`. The other categories are routed as follows.

1. **Use `organizationBalance` for ASSETS, BALANCE and HISTORICAL_BALANCE.** The ASSETS codes are RAW_BALANCES (Asset Balances), RAW_BALANCES_V2 (Asset Balances V2), BALANCE_TRENDS (Balance Trends), INTERNAL_ACCOUNTS_BALANCES (Wallet Balances), COST_BASIS_STACK_PER_ASSET (Cost Basis Stack Per Asset), DAILY_ASSET_PRICING (Asset Fiat Values), REEVALUATION (Revaluation Report) and ARCHIVED_BALANCES (Asset Balances - Archives), the last of which needs special handling. Historical Balance Format uses HISTORICAL_BALANCE as both code and category.

2. **Treat Cost Basis Inventory as an exception.** Its code is COST_BASIS_INVENTORY and its category is BALANCE, but it needs extra parameters and the skill says to trigger it through `transaction`, not `organizationBalance`.

3. **Use `internalAccount` for ACCOUNTS and GENERAL.** Under ACCOUNTS sit INTERNAL_ACCOUNTS (Organization Wallets), CONTACTS (Contacts) and THIRD_PARTY_ADDRESSES (Third Party Addresses). Under GENERAL sit CHART_OF_ACCOUNT (Chart of Account), ERP_RULES (ERP Rules) and CONNECTED_CUSTODIANS (Connected Custodians).

4. **Use the dedicated query for the remaining three.** Staking Rewards & Positions (STAKING_DATA) goes to `stakingYieldRecord`, Audit Trail / Log (AUDIT_LOG) to `auditLog`, and Login History (LOGIN_HISTORY) to `loginHistoryExport`. In each, code and category are the same word.

5. **Run the query with the MCP `execute` tool.** When unsure of it, check it beforehand with `validate_query`.

Two similar names lead to different queries: Wallet Balances (INTERNAL_ACCOUNTS_BALANCES) goes to `organizationBalance`, whereas Organization Wallets (INTERNAL_ACCOUNTS) goes to `internalAccount`.